Three steps launch a Claude Managed Agents (beta) session with async tools and a $25.00 ceiling from Rust. First, express the ceiling as a string of cents. Second, describe the session: the stored agent and environment IDs go before `.build()`, and the async tools and budget settings follow it. A budget left out here can't be attached later. Third, await `client.beta().sessions().create(params)`.

```rust
// 1. 2500 cents
let cap = BetaMonetaryAmount::builder().amount("2500").currency(BetaCurrency::Usd).build();
// 2. Session parameters
let params = SessionCreateParams::builder()
    .agent(&agent_id)
    .environment_id(&environment_id)
    .build()
    .async_tools(BetaManagedAgentsSessionAsyncToolsParams::enabled())
    .budget(BetaManagedAgentsBudget::limit(cap));
// 3. Create
let session = client.beta().sessions().create(params).await?;
```